# Troubleshooting: grants rejected at the token endpoint

These entries are for operators whose OAuth authorization server accepts workload authorization grants, the signed JWTs that Anthropic sends for agents in Claude Managed Agents (beta, available by request). In each case the server rejects a grant, and the task is to learn whether the rejection is correct.

**Signature checks begin to fail, and the `kid` is unknown.** Anthropic rotates its signing keys, so a key set that was downloaded once can go stale. Reload the key set whenever a grant's key ID (`kid`) is unfamiliar, and add a regular refresh.

**A grant captured for testing is rejected a few minutes later.** This is expected. A grant lasts 45 seconds at most from its issue time. Anthropic supplies `iat`, `nbf` and `exp` for issue, not-before and expiry time, along with `jti` as a unique ID.

**The audience check fails.** The `aud` claim is an array with a single item: your authorization server's issuer URL, copied exactly from your metadata, such as `["https://auth.example.com"]`. Compare the value that your check expects with the issuer URL that your metadata publishes.

**The parser refuses a claim that it has never seen.** Change the parser. Unrecognized claims should be ignored.

**A check fails for a valid reason.** Respond with a standard OAuth error, for example `invalid_grant` or `invalid_scope`, and issue no token.